`$tool->allowedCallers` holds enum values, not enum cases, in v1 of the Claude API PHP SDK (API version `2026-10-21`), even when you built the tool with a case. Looking for the case itself in that property returns false, and no exception signals the problem. Compare with the case's value instead.

```php
$tool = CodeExecutionTool20250825::with(allowedCallers: [AllowedCaller::DIRECT]);

// Before
in_array(AllowedCaller::DIRECT, $tool->allowedCallers, true);

// After
in_array(AllowedCaller::DIRECT->value, $tool->allowedCallers, true);
```